**I'm new to this. I have a Benchling account, so once I click "Add to Claude" on the Benchling connector I should be good to go, right?**

Not necessarily, because having a Benchling account is not the whole requirement. The Benchling connector's listing in the Claude marketplace states: "To use, AI Chat must be enabled in your Benchling account." AI Chat is therefore something to check on the Benchling side before relying on the connector in Claude. The connector itself brings Benchling's scientific AI into Claude, letting you ask questions about your research and get answers drawn from your Benchling data, and using it depends on that setting being enabled.